After receiving a leveled lesson plan, a state-history teacher sees a closing question about how his students have been doing lately. He has little time and wonders whether he has to answer.

He doesn't. The social studies reference in Anthropic's `k12-lesson-differentiation` skill has Claude ask, after generating the default tiered plan: "Do you have any recent signals about where students are — a vocabulary check, a prior sourcing task, or exit ticket results?" The reference treats the reply as "a useful refinement, not a required input."

Its reasoning is that formative assessment data in social studies mainly helps confirm which of two default barriers to weight more heavily: vocabulary or the sourcing routine. Such data rarely changes the scaffold type entirely. If he shares last week's exit ticket results, they mainly help settle that weighting. If he skips the question, he already has the default plan.